**Q: Could you walk me through what a month-end close looks like with Anthropic's Finance & Accounting plugin? I'd like to see the actual commands in order.**

The plugin's README, in anthropics/knowledge-work-plugins, gives a six-step example for the sample period 2024-12:

```
/journal-entry ap-accrual 2024-12
/journal-entry prepaid 2024-12
/journal-entry fixed-assets 2024-12
/reconciliation cash 2024-12
/reconciliation accounts-receivable 2024-12
/income-statement monthly 2024-12
```

Three journal entry steps come first: generating accounts payable (AP) accrual entries, amortizing prepaid expenses and booking depreciation. Two reconciliations follow, one for bank accounts and one for the accounts receivable (AR) subledger. The last command generates the profit and loss statement (P&L) with flux analysis. Qualified financial professionals should review the outputs before they are used in financial reporting.